**Turning an Approve button into an event**

A reviewer clicks Approve or Reject on a tool call that a Claude Managed Agents (beta) agent wants to make. The session needs two values: the ID of the tool call event and the string `"allow"` or `"deny"`. They go in `tool_use_id` (Java `toolUseId`, PHP `toolUseID`, C# and Go `ToolUseID`) and `result` (C# and Go `Result`) of a `user.tool_confirmation` event. In Python, with `approved` holding the reviewer's choice:

```python
client.beta.sessions.events.send(
    session.id,
    events=[
        {
            "type": "user.tool_confirmation",
            "tool_use_id": event.id,
            "result": "allow" if approved else "deny",
        },
    ],
)
```